**Redaction and the audit trail**

Redaction, in a Claude Managed Agents memory store (beta), scrubs the content out of a historical memory version, which is the immutable record created when a memory is changed. The audit trail survives: who did what, and when, remains on record. Removing the text while preserving that accountability is what makes redaction suited to compliance workflows. One restriction applies. A version that is currently the head of a live memory can't be redacted until a newer version is written or the memory is deleted.